The word "summaries" in "Streaming thinking summaries", one of Anthropic's thinking examples for Claude Platform, is literal. Thinking is the reasoning Claude performs before answering, and the text this example shows as it arrives is a summary of that reasoning. A different model writes the summary from Claude's full thinking and preserves the key ideas. The raw thinking is not returned by any `display` value. A developer with the rare need for it is directed to Anthropic sales at sales@anthropic.com.